# The eligibility mark on a Claude user profile

A company that serves Claude to its own customers ("end customers") represents them with user profiles. Before it can offer one of them zero data retention (ZDR), it must place an eligibility mark on that profile.

The mark is a statement to Anthropic. It says the company established eligibility in the way its terms require. Where the terms call for records, it also says the company holds them, and Anthropic might audit them. A mark covers only the end customer who was checked, so the profile can't be reused for anyone else.

In the API, the mark is the key `efs_edc_20261119` inside `policy_attestations`, written with `POST /v1/user_profiles/{id}`. It takes one of two values:

- `{"type": "list", "eligibility_list_id": "elst_..."}` names the version of Anthropic's eligibility list that the end customer was matched against.
- `{"type": "policy"}` is for an end customer who meets criteria Anthropic approved in writing.

The update leaves other keys in `policy_attestations` untouched.

Marking is a beta feature. The `anthropic-beta` header must carry `platform-efs-attestation-2026-11-05` and no beta starting with `user-profiles-`. SDK and CLI users call the beta method and supply the beta themselves, as in this Python example for the written-criteria case:

```python
client = anthropic.Anthropic()

profile = client.beta.user_profiles.update(
    "uprof_011CZkZCu8hGbp5mYRQgUmz9",
    policy_attestations={"efs_edc_20261119": {"type": "policy"}},
    betas=["platform-efs-attestation-2026-11-05"],
)

print(profile.policy_attestations)
```

The printed value shows the mark, since the response includes it. To read it at a later time, retrieve the profile with that same beta header. From then on, every request made for this end customer must include the user profile's ID.